Tomasz runs a small bakery whose website carries his name and a short story about his family. A customer tells him that AI companies go hunting for details like these, and he asks his niece, a Claude Free user, whether Anthropic does that and what for.

She can give him Anthropic's stated position. Anthropic does not actively set out to use personal data to train its models. A large amount of data on the Internet relates to people, though, so the training data for Claude may incidentally include personal data, meaning it comes along with other content without being sought out. Anthropic also limits the purpose: personal data included in training data is used only to help the models learn about language and how to understand and respond to it. So text about people can be present in the data, but collecting it is not the aim.